The design team at a fitness startup does all its work in Figma. Dmitri, the front-end developer, has been describing each screen to Claude Code in words: a card here, a button there, roughly this much spacing. Details get lost in the retelling, and he wants Claude to have access to the designs themselves.

`figma-context-mcp` fits this need, because it exposes Figma designs to Claude. It is an MCP server, which means it plugs into Claude Code through the Model Context Protocol (MCP), the protocol Claude Code uses to connect to external services and tools. Dmitri adds it by running `claude mcp add [server-name] [command-to-start-server]` in his terminal, with a name and the server's start command in place of the brackets. From then on, the built-in MCP client in Claude Code connects to it automatically at startup.